**Q: If I build an agent with Nimble's Agent Builder, can the Web Expert skill then use it without me wiring anything up? That's my understanding, but I'd like to confirm.**

Your understanding is right. In the Nimble plugin for Claude, agents made with the Agent Builder skill become available to the Web Expert skill automatically. The Agent Builder creates reusable extraction agents, and the Web Expert handles one-off fetches and live lookups. Because built agents carry over on their own, the two skills form a feedback loop between ad-hoc extraction and repeatable pipelines: an agent built for a recurring job is also on hand for quick, one-time requests.